People who want to send, request and split money with friends without leaving Claude can do so through a marketplace plugin called Versine. Claude handles the conversational side of these tasks, while approval stays with the account holder: according to the plugin's marketplace listing, each payment has to be approved by the user inside the Versine app.